A game studio runs a quest-scripting helper in which Claude calls a `spawn_enemy` function. Counts sometimes arrive as text, so the developer wants enforced types. Before switching on enforcement, he wants a plain answer on what gets stored as a result.

Strict tool use on Claude Platform, enabled with `strict: true` on a tool definition, makes tool inputs follow the tool's JSON Schema. Its zero data retention (ZDR) status is eligible, but qualified. Prompts and Claude's outputs are not stored. Only the JSON schema is cached, for up to 24 hours since last use. Restrictions also apply to Covered Models, so he should check whether his chosen model is in that group.

For the studio, the parameter definition of `spawn_enemy` is the part that is cached. The applicable endpoint is `/v1/messages`.